A two-person team builds a study app with three kinds of calls to Claude Sonnet 5.5: quick vocabulary hints, ordinary homework explanations, and competition-level proofs. Students complain that hints arrive slowly, while the team wants more careful reasoning on the proofs.

The setting for this is the effort level of extended thinking on the Claude API, passed as `output_config={"effort": ...}`. It steers how hard Claude reasons before answering. The recommended approach on Claude Sonnet 5.5 is to begin at the default, `"high"`, move down to `"medium"` or `"low"` where latency and cost matter more than depth, and reserve `"xhigh"` or `"max"` for the hardest problems. With the Python SDK the team picks a level per call type:

```python
import anthropic

client = anthropic.Anthropic()
EFFORT = {"hint": "low", "homework": "high", "proof": "xhigh"}

def ask(kind, question):
    return client.messages.create(
        model="claude-sonnet-5-5",
        max_tokens=16000,
        thinking={"type": "adaptive"},
        output_config={"effort": EFFORT[kind]},
        messages=[{"role": "user", "content": question}],
    )
```